API version `2026-10-21` can become part of a migration to Claude Opus 5.6 for code that uses SDK constants. The constant for the model arrives with the latest version of the SDK, so the SDK has to be updated. When that latest version is a new major version of the SDK, the application must also migrate to API version `2026-10-21`.